Device configuration, events, logs, telemetry and streams each appear in the tool names of a computer vision plugin in the Claude marketplace. Four tools are named for configuration: `devices_get_config`, `devices_get_config_history`, `devices_get_default_config` and `devices_update_config`. Three more are `devices_get_events`, `devices_get_logs` and `devices_get_telemetry`, and streams have `devices_streams_get` and `devices_streams_list`. With `devices_create`, `devices_get` and `devices_list`, these make up the twelve device tools in the Roboflow plugin for Claude.